**Does archiving the same dream twice cause an error?**

*I'm writing a cleanup script against the Claude API's Dreams API, and it might retry after a network timeout. I assume a second archive call on the same dream will fail, so do I need to track which ones I've already done?*

That assumption is wrong, and you don't need the tracking for this reason. When `POST /v1/dreams/{dream_id}/archive` is called on a dream that is already archived, it returns that dream unchanged.

The case your script should handle is a different one: a dream whose status is `pending` or `running` produces a 400 error and has to be canceled before archiving. Since the Dreams API is in research preview, expect that request and response shapes may change.